**Two meanings of `BetaSkill` after upgrading the PHP SDK**

Noor upgrades a slide-generation service past version 0.45.0 of the Anthropic PHP SDK, and her imports break. One file imports `Anthropic\Beta\Messages\BetaSkill`, and another type-hints `SkillGetResponse`.

Version 0.45.0 (2026-08-31) reassigned these names in the beta services. The class that refers to a Skill from a container in beta Messages, with `skillID`, `type` and `version`, was renamed from `Anthropic\Beta\Messages\BetaSkill` to `BetaContainerSkill`.

The name `BetaSkill` moved to a different job. `Anthropic\Beta\Skills\BetaSkill` became the Skill object returned by `create()`, `retrieve()` and `list()` on `$client->beta->skills`, replacing `SkillNewResponse`, `SkillGetResponse` and `SkillListResponse`.

Noor changes the first file to `BetaContainerSkill` and the second to `Anthropic\Beta\Skills\BetaSkill`. She checks the namespace on every import, because pointing the first file at the new `BetaSkill` would select the wrong class.